**Which plans include Claude's dashboard and animation betas**

A paid Claude plan is needed to have Claude build a live dashboard from company data, and a Team or Enterprise plan is needed to have it produce an animated explainer. Those were the plan conditions Anthropic set on October 8, 2026, when it released both features in beta. The dashboard feature is named Claude Dashboards, and the animation feature is named Claude Motion.